On a new iPhone or iPad, after a reinstall of the Claude app, or after a fresh sign-in, opening the app restores the widgets that Claude made for you, but without the entries you had logged. Two setup steps may have to be repeated: placing each widget on the Home Screen and granting access by tapping "Allow." This is how custom widgets in Claude for iOS, a beta on Pro, Max, and Ultra, are recovered.